Before writing any integration code, Marcus wants to register one test customer of his invoicing product with Anthropic from a terminal and see what comes back. His company calls Anthropic directly and has an API key in an environment variable.

He needs the Claude API's beta Create User Profile endpoint, which registers an end customer and returns an ID for later requests. On the direct Claude API the URL is `https://api.anthropic.com/v1/user_profiles`, and the API key goes in the `Authorization` header as a bearer token:

```bash
curl https://api.anthropic.com/v1/user_profiles \
    -H 'Content-Type: application/json' \
    -H 'anthropic-version: 2026-10-21' \
    -H "Authorization: Bearer $ANTHROPIC_API_KEY" \
    -d '{"metadata": {}, "name": "Example User"}'
```

The double quotes around the `Authorization` header let the shell expand `$ANTHROPIC_API_KEY`. The other two headers declare a JSON body and the API version `2026-10-21`.